**What would be lost by dropping just this change?**

A team reviewing a faster Claude API configuration may ask what happens to seconds, quality and cost per task if one particular change is switched off and the rest stay. A measured latency search, which weighs many changes on an eval, answers by running exactly that removal. The movement it records is called the change's share. Anyone who totals these answers and finds a mismatch with the overall improvement has not necessarily found an error, because interacting changes produce shares that need not add up to the full gain.